The full output template for brand guidelines in the Brand Voice plugin, a Claude Cowork plugin by Tribe AI, is stored in `guideline-template.md`. A companion file, `confidence-scoring.md`, sets out the methodology for scoring. Someone looking for either document should open `skills/guideline-generation/references/`, because both are reference files of the skill called `guideline-generation`.